The Zoho Desk plugin for Claude, which automates customer support workflows in Zoho Desk, offers four MCP tools for replies and ticket conversations. `sendReply` is the tool for replies. The other three are retrieval tools: `getThreads` and `getThread` deal with threads, in the plural and the singular, while `getTicketConversations` is named for the conversations on a ticket.